An accounts payable supervisor is describing three checks. The system blocks certain payments by itself, a manager judges unusual invoices, and an analyst reviews a report that the system produces. He cannot decide whether the third counts as a person's check or the system's.

The sox-testing skill in Anthropic's Finance & Accounting plugin (anthropics/knowledge-work-plugins) distinguishes three SOX control types. Automated controls are system-enforced, with no manual intervention. Manual controls are performed by personnel using judgment. IT-dependent manual controls are manual controls that rely on system-generated data.

By those definitions, the payment block is automated and the manager's invoice review is manual. The analyst's review is IT-dependent manual, because a person performs it while relying on data the system generated. The type is recorded in the skill's control matrix and again on the workpaper line `Control Type: [Manual/Automated/IT-Dependent Manual]`.